**Custom UI mode in the Zoom Meeting SDK for Windows**

The Zoom plugin, found in the partner-built folder of Anthropic's knowledge-work-plugins GitHub repository, has a skill for the Zoom Meeting SDK on Windows. Among that skill's examples is "Custom UI Video Rendering," a C++ meeting app built in Custom UI mode. The app supplies its own Win32 window and lets the SDK draw video inside it through `ICustomizedVideoContainer`. It shows an active speaker element that auto-follows whoever is talking, shows a gallery element for each participant, and handles screen sharing through `ICustomizedShareRender`.

A single setting selects this mode. Before `InitSDK` is called, the `InitParam` structure must carry the Custom UI flag:

```cpp
initParam.obConfigOpts.optionalFeatures = ENABLE_CUSTOMIZED_UI_FLAG;

SDKError err = InitSDK(initParam);
```

The example's comment marks the first line as critical, because it is what makes the app run in Custom UI mode.

After initialization the app authenticates with `AuthSDK` using a JWT and then calls `JoinMeeting`. The interface is then built in two stages, both driven by the `onMeetingStatusChanged` callback. When the callback reports `MEETING_STATUS_CONNECTING`, the app creates its window and the Custom UI manager, and the video container is created at this stage too. When it reports `MEETING_STATUS_INMEETING`, the app creates the video elements and subscribes to participants.

From then on a message loop processes both window events and SDK callbacks. When the meeting ends, the app destroys everything it created.